**Listing the actions an agent wasn't allowed to take**

Priya runs a nightly agent that tidies her company's billing repository. Some mornings the work is half done, and she searches raw logs to guess which actions were blocked.

Her agent is built on the TypeScript Agent SDK (`@anthropic-ai/claude-agent-sdk`), which already records this. The result message has a `permission_denials` array, and each entry is an `SDKPermissionDenial` describing one denied tool use:

```typescript
type SDKPermissionDenial = {
  tool_name: string;
  tool_use_id: string;
  tool_input: Record<string, unknown>;
  auto_mode_unchecked?: "no_check_in_session" | "no_verdict";
};
```

Priya can print `tool_name` and `tool_input` from each entry for her morning report and keep `tool_use_id` as the identifier. The optional `auto_mode_unchecked` field requires Agent SDK v0.3.337 or later. The array is the authoritative record of denials, whereas the streamed `SDKPermissionDeniedMessage` event is best-effort and occasionally isn't emitted.